**Storage folder and Trusted folders in Claude Desktop**

Storage folder, in the Settings of Claude Desktop, is where to look for the folder that Claude Cowork saved its work to. That folder is still there in the new Claude experience that merges Cowork and chat. Trusted folders is a separate list, showing the folders you gave Cowork access to. The new experience rolls out in stages on Pro, Max, and Ultra plans, and it is available on Team and Enterprise plans where Chat and Cowork unified is turned on.